**I assume I have to sign up with WorkOS before I can set up AuthKit. Correct?**

No. According to the WorkOS plugin listing in the Claude marketplace, WorkOS AuthKit can be set up with no WorkOS account at all. The listing points to one command:

```
npx workos@latest install
```

That command provisions an environment, and you can claim the environment later. In the listing's own words: "Set up WorkOS AuthKit with no account: npx workos@latest install provisions an environment you can claim later." So the setup comes first, and claiming the environment is a step that can wait.